To leave a latent space that represents biological variation, a model can be given information about each dataset's system at two points: once at the encoder, alongside the input counts, and again at the decoder, which reconstructs the counts from the latent z. Both components are thus conditioned on system information. The bio-research plugin's scvi-tools skill, in `batch_correction_sysvi.md`, shows this design as the architecture of sysVI.